**Hi! My side project has Claude Opus 4.8 operating a desktop app through computer use, and I'm paying out of pocket. Which knobs can I turn to spend less?**

Start with the resolution of the images you send. For particularly cost-sensitive workloads on Claude Opus 4.8, 720p and 1366×768 are lower-cost options that keep strong performance. For comparison, 1080p is the size that Anthropic's internal testing found to balance performance and cost well.

The second knob is the effort parameter, which trades capability for faster speed and lower cost. Its levels are `low`, `medium`, `high`, `xhigh` and `max`, and experimenting with them can help tune the model's behavior. Test these options on your app's real tasks, because your own testing is how you find the ideal settings.